DoorDash co-founder Andy Fang argued on "Office Hours with Boris Cherny" that really taking advantage of AI velocity is "not just an engineering problem, it's a whole company problem." In his view, cross-functional leaders have to be brought in and change the way they work before that speed can be unlocked. He used product review as the example: the company needs to be okay with it not necessarily working the same way, and can ask whether it needs product review at all.